Step 3 of the clinical-trial-protocol skill, in Anthropic's anthropics/healthcare repository, adds extra content for a device on the 510(k) pathway. The protocol names the predicate device or devices (those the study device is compared with), the manufacturer, and the predicate's 510(k) number, called the K-number. It gives a substantial equivalence rationale resting on similar intended use, similar technological characteristics (materials, design, energy source) and similar performance data. It also lists key differences from the predicate and justifies why they don't affect safety or effectiveness.